# Troubleshooting saved Claude Code workflow scripts

These entries cover dynamic workflows in Claude Code: JavaScript scripts whose `agent()` calls spawn subagents and whose `pipeline()` calls run one subagent per list item.

**The results array contains `null`.**
An agent that you stopped mid-run, or that met an unrecoverable API error, resolves to `null`. `pipeline()` leaves those values in its results, and it also keeps the slot of an agent that stalled on every attempt. Drop them before using the results:

```javascript
return audits.filter(Boolean)
```

**A call with a large `schema` returns `null` in auto mode.**
The `schema` option describes the JSON a subagent must return. From February 16, 2027, a subagent starts in the auto permission mode only when its schema fits within 4,096 characters, with descriptions excluded from the count. Above that size, the call resolves to `null`. Shorten the schema.

**An `agent()` call fails with a validation error.**
The subagent's output did not match the schema after five attempts. The error includes the last validation failure, so read that first. Set `MAX_STRUCTURED_OUTPUT_RETRIES` to change the number of attempts.

**`/<name>` disappeared from `/` autocomplete.**
Claude Code drops the command when the `meta` block holds anything other than literal values, such as a variable, a function call, or a spread. Keep `export const meta` as the first statement, written as a plain object literal with a `name` and a `description`.

**The script throws when it reads the time or a random number.**
`Date.now()`, `Math.random()`, and `new Date()` with no argument all throw inside a workflow script. Claude Code does this so that a relaunched run repeats the same `agent()` calls. Supply a timestamp through `args`, the global that holds the input given when the workflow is invoked.